**Using a model ID with no constant in Claude for Foundation Models**

*The model I want has no `ClaudeModel` constant. I assumed I could pass the ID string and let the package work out the rest. Can I?*

The ID alone isn't enough. The beta Claude for Foundation Models Swift package deliberately offers no shorthand that guesses what an unknown model supports, since sending a field the model rejects is a hard error. Build a `ClaudeModel` yourself, stating the ID and its capabilities, then hand it to `ClaudeLanguageModel`:

```swift
let model = ClaudeModel(
  id: "claude-experimental-x",
  capabilities: .init(samplingParams: false, effortLevels: [.low, .high])
)
ClaudeLanguageModel(name: model, auth: auth)
```

This illustrative model is declared as taking no sampling parameters and only the `low` and `high` effort levels. `auth` is your credential setting.